**Two things that every customer-billed request has to get right**

Billing a customer for a Claude API request takes a correct profile and a correct credential. The profile named is the one that this customer linked. The credential is either the connection's own access token or the operator service account of the app used for linking. Borrowing the service account of another of your apps fails unless the customer also linked through that app. Such a mistake is repaired in the request, and a fresh connection doesn't help. Linked billing, in beta under Claude Platform OAuth, reports it as 403 `user_profile_billing_not_authorized`.